**Sent three times, counted once**

"Audit this repo for security issues and report findings." In Anthropic's illustrative loop, that user message goes to the Claude API on the first, second and third requests, because the client resends the full conversation each time. The first assistant message, with its thinking and `bash` call, is sent back twice. Neither repetition adds a second deduction. The allowance being drawn down is a task budget (`task_budget`, beta header `task-budgets-2026-03-13`), which measures what Claude sees in the loop rather than what the request payload contains.